Three ways of signing in are available when Claude Desktop is connected to a Denodo MCP Server for querying Denodo Virtual DataPort databases. A user can supply a username and password through Basic Auth, provide an OAuth bearer token, or go through the OAuth Authorization Code flow. All three are supported by the Denodo MCP Connector, listed in the Claude marketplace.